**Two misses and the card goes to verbal drill**

Flipping a card again will not fix a concept that a law student does not actually understand; talking it through is the intended remedy. The threshold is two or more wrong answers on the same card, at which point the card is sent to `/law-student:socratic-drill` to be worked through verbally. This handoff is one of the integrations defined by the flashcards skill in the law-student plugin, which Anthropic publishes in its claude-for-legal repository.